A robotics researcher, Dmitri, wants to run image analysis on frames from remote demos held over Zoom. His bot is in the call, but he needs to ask for the picture and know right away whether the request worked.

In Step 4 of the Zoom plugin's Meeting SDK Bot (Linux) guide, found in anthropics/knowledge-work-plugins, raw video is subscribed through the video controller and its helper. The single argument is a delegate, an `IZoomSDKVideoRawDataDelegate` through which YUV420 frames arrive. The call returns an `SDKError`, which the sample compares with `SDKERR_SUCCESS` to detect failure:

```cpp
IZoomSDKVideoRawDataDelegate* videoDelegate = new MyVideoDelegate();
SDKError videoErr = meetingService->GetMeetingVideoController()
    ->GetMeetingVideoHelper()
    ->subscribe(videoDelegate);

if (videoErr != SDKERR_SUCCESS) {
    cerr << "[VIDEO] Subscribe failed: " << videoErr << endl;
} else {
    cout << "[VIDEO] Subscribed to video streams" << endl;
}
```

The guide runs this only after `StartRawRecording()` has succeeded and enabled access to the raw streams.